A real-estate listing agent ran fine with a small driver that supports three browser actions. After the developer added a timing wrapper, Claude was offered actions that the driver has no code for.

The wrapper overrides `execute`, and that changes what gets offered. In the browser toolset of the Anthropic Python and TypeScript SDKs (beta), a member (one tool in the toolset) that you don't implement is normally sent to the API as disabled. Once a class overrides `execute`, the SDK counts every member as implemented, so Claude is offered each member that's on by default.

Turn the unserved members off with `configs` before using the driver. In Python, if the wrapped class `TracedBrowser` can't serve `find`:

```python
browser = TracedBrowser(backend, configs={"find": {"enabled": False}})
```

Add an entry for every other default-on member that the driver lacks.